# How to Draw Zoom Video SDK Raw Frames with GDI on Windows

The partner-built Zoom plugin in Anthropic's knowledge-work-plugins repository includes a Windows Video SDK guide. It covers the Raw Data Pipe, the rendering path in which the application receives YUV420 frames, converts them to RGB and draws them itself. For the drawing step, the guide gives this GDI function:

```cpp
void RenderToWindow(unsigned char* rgbBuffer, int width, int height, HWND hwnd) {
    HDC hdc = GetDC(hwnd);
    
    BITMAPINFO bmi = {};
    bmi.bmiHeader.biSize = sizeof(BITMAPINFOHEADER);
    bmi.bmiHeader.biWidth = width;
    bmi.bmiHeader.biHeight = -height;  // Negative for top-down
    bmi.bmiHeader.biPlanes = 1;
    bmi.bmiHeader.biBitCount = 24;
    bmi.bmiHeader.biCompression = BI_RGB;
    
    RECT rect;
    GetClientRect(hwnd, &rect);
    
    StretchDIBits(hdc,
        0, 0, rect.right, rect.bottom,  // Destination
        0, 0, width, height,             // Source
        rgbBuffer, &bmi,
        DIB_RGB_COLORS, SRCCOPY);
    
    ReleaseDC(hwnd, hdc);
}
```

1. Obtain the window's `HDC` by calling `GetDC(hwnd)`.
2. Describe the buffer in a `BITMAPINFO`: one plane, 24 bits and `BI_RGB` compression. Negate the height, because a negative `biHeight` makes the bitmap top-down.
3. Ask `GetClientRect` for the size of the window's client area.
4. Call `StretchDIBits` with `DIB_RGB_COLORS` and `SRCCOPY` to draw the whole frame across the full client rectangle.
5. Finish with `ReleaseDC(hwnd, hdc)`.

The guide warns about the cost of this path. Manual rendering may show tearing, there is more code to maintain, and it runs slower than the Canvas API, the alternative in which the SDK renders to the window. The path is also CPU intensive, and YUV conversion can cause frame drops. The guide estimates that conversion at about 5-10 ms per frame at 720p and says to expect some dropped frames at high resolutions. It advises moving the conversion off the UI thread and considering pre-allocated buffers.